The exhausted-balance response from the Claude API reads:

```text
Your credit balance is too low to access the Anthropic API. Please go to Plans & Billing to upgrade or purchase credits.
```

It is what requests return once an organization's credit balance is used up. One case is a Claude Console organization that has spent the monthly API credits from its Claude Max, Ultra, or Team plan and holds no purchased credits. Purchasing credits or turning on auto-reload at `platform.claude.com/spending/billing` lets the organization keep building.